**Glossary: terms used in hill-climb reporting**

These definitions apply to the HTML reports of `/claude-api hillclimb`, the claude-api skill's loop for improving a Claude app against a fixed eval.

**Full viewer.** The builder `build-report.mjs`. It writes a self-contained `report.html` into the flow directory, holding an exec-summary table, trend charts, side-by-side transcript comparison and the diff for each round.

**Lite report.** The output of `build-report-lite.mjs`: a summary table plus one row per case, with the primary metric for each round and a link to each trace file.

**Trace file.** The transcript of an eval case. In the correct format it is a JSON list of `{role, content}` turns:

```json
[
  {"role": "user", "content": "Where is my order?"},
  {"role": "assistant", "content": "It shipped on Monday."}
]
```

**Turn card.** The way the full viewer displays one turn of a well-formed transcript. A transcript that appears as a single text blob has a trace-format problem.

**`N/M cases` badge.** The full viewer's marker for a variant built from a partial run. The lite report offers only a reduced case count in the same situation. Neither partial report is fit to publish.

**Adapter.** A small piece of code, typically a few dozen lines, that lets the full viewer display a run directory whose shape differs from the standard layout. It follows `shared/evals/report/SCHEMA.md` and is passed straight to `render()`. Its work has three parts: building `Turn[]` out of raw content blocks, deriving `RepResult.perf` from `usage`, and declaring the metrics.